**Are some filters usage-only or cost-only in Anthropic's analytics API? My `service_tier` filter returns nothing on our Claude Enterprise org, and I wonder if I picked the wrong endpoint.**

The endpoint isn't the cause. Every filter in the beta Usage and Cost Analytics API works on both `/v1/organizations/analytics/usage` and `/v1/organizations/analytics/cost`.

Your organization type explains it. On Claude Enterprise, a filter on `api_key_id`, `workspace_id` or `service_tier` matches nothing, and the API returns no error to tell you so. The response is simply empty, which is easy to misread as no activity. Remove those three filters from queries that run against a Claude Enterprise organization, especially if the query was first written for a Console organization.